**My benchmark sweeps adaptive thinking over every Opus from 4.6 to 5.6. How many of those runs can happen on Foundry hosted on Azure?**

Three of the six. Microsoft Foundry (hosted on Azure) lists adaptive thinking through the Messages API for Claude Opus 5.5, Claude Opus 5, and Claude Opus 4.8. Claude Opus 5.6, Claude Opus 4.7, and Claude Opus 4.6 aren't on the Azure-hosted list, so the gap is at both ends of your range.

Adaptive thinking means that Claude determines per request whether to think and for how long. For the complete sweep, Microsoft Foundry (hosted on Anthropic) lists all six Opus models for the feature through the Messages API.